Two platform engineers at a travel company each thought the other was registering the team's cloud-hosted key with their Claude organization. Mei wants to know whether zero, one or two entries were made, and she needs an identifier for each to put in the team's runbook.

She can query the Claude Compliance API activity feed, `GET /v1/compliance/activities`, for the type `org_external_key_created` (object `OrgExternalKeyCreated`). It records that a CMEK external key config, a configuration for a key backed by a KMS provider, was created.

```
GET /v1/compliance/activities?activity_types[]=org_external_key_created
```

The `external_key_id` string holds the tagged ID of the created external key config, which is the identifier Mei is after. The `provider` field names the KMS provider backing the key: `"aws"`, `"azure"`, `"gcp"` or `"unspecified"`. The `org_external_key_updated` and `org_external_key_deleted` activities also carry `external_key_id`, so she can follow the same config through later changes.